**Worked example: an evidence table with the Consensus connector for Claude**

Suppose a graduate student wants a table of studies on exercise and sleep quality, and has added Consensus to Claude. Consensus is a connector that gives Claude access to peer-reviewed scientific literature. The steps below follow the capabilities described in its Claude marketplace listing.

**Step 1: Ask.** The student writes the question in plain language: "Does regular exercise improve sleep quality?" The listing says that Consensus searches more than 400 million academic papers from Semantic Scholar, OpenAlex, and PubMed, and returns the most relevant studies so that answers can cite the research behind them.

**Step 2: Narrow.** Results can be limited by publication year, study design, human studies, or field of study. The study designs given as examples are randomized controlled trials, meta-analyses, and systematic reviews. The student asks for randomized controlled trials among human studies.

**Step 3: Review.** Consensus lets users look over paper details such as authors, journal, year, citation count, abstract, and DOI when available. A DOI (digital object identifier) is a persistent identifier for a publication. The student reads the abstracts and decides which papers belong in the table.

**Step 4: Build.** The student asks Claude for an evidence table with columns for authors, journal, year, and citation count. Evidence tables are one of three outputs that the listing says Consensus can ground in citable sources; summaries and literature reviews are the other two. Each paper comes with a link to it on consensus.app.